**Q: IT admin here. Our desktops run Office LTSC 2021, and we're looking at 2024. Is Claude for Outlook known to work on either?**

Neither has been tested. Anthropic has not tested Claude for Outlook with the perpetual or volume-licensed editions of Outlook 2021 or Outlook 2024, and that includes Office LTSC. This differs from the perpetual and volume-licensed editions of Outlook 2016 and 2019, which are explicitly not supported.

For your current desktops, note that Microsoft ended support for Office 2021 and Office LTSC 2021 on October 13, 2026. The clients that Claude for Outlook does support are Outlook on the web, new and classic Outlook on Windows with a Microsoft 365 subscription, and Outlook on Mac with a Microsoft 365 subscription and macOS 13.3 or later.